**Q: I'm writing runbooks for two teams that will run the Claude Enterprise MCP tunnel, one on Kubernetes and one on a plain Linux box. Do I need two versions of the release check, and where does it go in the sequence?**

One version covers both teams. Verifying a release of the MCP tunnel stack is the same step whether you deploy with Helm or with Docker Compose, so you can write it once and reference it from each runbook.

Put it ahead of deployment: verify the release first, then deploy. The runbooks do diverge on a related task, which is finding out what an existing install runs. The Helm team uses `helm list -n mcp-tunnel` for the chart version, while the Docker Compose team reads the image digests in the deployment directory's `.env` file.